**Encryption key configured.** is the success message on Claude Enterprise after an AWS KMS key is submitted as a customer-managed encryption key (CMEK). The check that precedes it can take up to 30 seconds. Click **Done** when it appears; the key protects data written from then on. The failure message is **The encryption key couldn't be added.**, in which case find the cause and retry.